After you let go of the push-to-talk key in Claude Code's hold-mode voice dictation, the transcribed text normally stays in the prompt until you press `Enter`. Users who want the release itself to send the prompt can change that. Automatic sending happens only for transcripts of three words or more. The change is made by adding `"autoSubmit": true` to the `voice` object in settings.